**A study schedule that adapts to results**

A daily schedule that adapts to past performance depends on a record of practice sessions, and Anthropic's claude-for-legal Law Student Plugin supplies both pieces. When a student works through a focused run of N questions on a subject, the results are written back into the long-term plan; the command for this is `/law-student:session <subject> <n>`. The plan itself, with its phases, its treatment of subjects by weakness and its schedule based on session history, is created or revised by `/law-student:study-plan`.